A Claude Code watch, the ongoing work on a pull request that follows `/ship`'s review or `/steward`, leaves the merge to you. Once checks pass and comments are answered, Claude can report that in the session. You then merge the pull request yourself. What can merge depends on your permissions and on the branch rules of your repository.